**Q: What comes first when swapping out a beta MCP tunnel: archiving the old one or building the new one?**

Build first; archiving is close to the end. For a Claude Enterprise tunnel whose page in claude.ai shows "This is a beta tunnel", the replacement runs in seven steps:

1. Set up a new tunnel next to the old install.
2. Add the new connectors.
3. Move members to the new connectors.
4. Remove the old connectors.
5. Stop the old install.
6. Archive the old tunnel.
7. Delete the old credentials.

Steps 2 to 4 exist because the new tunnel's domain gives each connector a new URL. The old tunnel has to keep working until it's replaced, and archiving is permanent, so don't pull step 6 forward.